A screenshot lands in the team chat at a bookstore chain. The developer of an internal shelf-planning assistant tried to change the workspace's data settings, found the option he wanted labeled **Ineligible**, and is asking coworkers to guess the cause.

Guessing isn't needed, because the Claude Console explains it. The option is the card for Enterprise Frontier Safeguards (EFS), in beta on Claude Platform. For an existing workspace, the card appears on the Data retention page after you switch from **Organization** to the workspace at the top. When the Console marks the **Enterprise Frontier Safeguards** card **Ineligible**, the badge has a tooltip that says why and what to do about it.

The developer should read that tooltip and take the action it names. One limit is worth knowing in advance: EFS can't be selected for the Default Workspace.